A dataset of corrected legal summaries does not have to be frozen after the first retraining. Each later case where Claude underperforms can join it, and the added examples refine the model's capabilities further. Kept up over time, the loop leads to a highly specialized summarizer for your legal work, a result that depends on not stopping after one round. This practice is the "improve iteratively" step of fine-tuning, a capability Claude currently has only through Amazon Bedrock.